**Since IT enabled `allowManagedDomainsOnly`, the sandbox proxy port in my Claude Code user settings seems to do nothing. I thought that key only touched domain lists?**

Its effects go further. While `sandbox.network.allowManagedDomainsOnly` is `true`, only managed settings can set a sandbox proxy port, such as `sandbox.network.httpProxyPort`, which points the sandbox at your own HTTP proxy. Your user-level value therefore doesn't apply. Claude Code also ignores some repository settings and auto mode's per-command allowed domains during that time.

The key is set only in managed settings, so your administrators would have to define the port there. When it is `false`, the default, domains from other settings files can merge into the sandbox's network allowlist.